A Console Admin API key (`sk-ant-admin01-...`, created in the Claude Console) gets its Compliance API scopes when you create it and never gains more. It reaches the Activity Feed, with `read:compliance_activities`, only if it was created while the Compliance API was on for the organization. It reaches Safety Cases and Safety Notices only if it was created while the Safety Cases API was available to the organization.